**Scrolling feels different after an update**

Noor, a graduate student, reads long Claude Code transcripts in fullscreen using the Ghostty terminal. She was used to scrolling that picked up speed and carried her quickly through a long session. After an update, getting back to the top takes more effort, and she wonders whether her mouse settings changed.

The difference comes from Claude Code. Version 2.1.352 (December 17, 2026) turned fullscreen scroll acceleration off by default in three terminals: Terminal.app, Ghostty and Rex. The feature was kept as an option. To get the earlier behavior back, Noor sets `wheelScrollAccelerationEnabled` to `true`. A labmate who uses Terminal.app or Rex can turn acceleration on again with the same setting.